**Batch result type for `schema_enforcement_failed`**

`schema_enforcement_failed` doesn't mark a batch request as failed. When a request in a Claude API batch stops for this reason, which models later than Claude 5.5 can return if structured output doesn't match the schema, its result type is `succeeded`. Check the stop reason of each batch result, and parse JSON output only when it is `end_turn`.